**Q: What does the recommended prompt for moving my memory into Claude actually pull out of my old assistant? There are a few things I'd rather not bring along.**

Anthropic's recommended export prompt, which you give to your current AI service, asks for:

- Your instructions about how to respond (tone, format, style, "always do X", "never do Y")
- Personal details: name, location, job, family, interests
- Projects, goals, and recurring topics
- Tools, languages, and frameworks you use
- Preferences and corrections you've made to the assistant's behavior
- Any other stored context

You don't have to use it unchanged. Customize the prompt to exclude any sensitive information before importing into Claude. Memory imports are experimental, so Claude may not always successfully incorporate what you import.